**Token validation in the reference Node.js bootstrap handler**

The reference Node.js handler for a Claude Desktop bootstrap server, the endpoint that returns per-user configuration, validates Microsoft Entra bearer tokens with the `jose` library. A failed verification returns `401`, and a valid token without an entitled role returns `403`.

```js
import { createRemoteJWKSet, jwtVerify } from "jose";

const TENANT = process.env.ENTRA_TENANT;
const CLIENT_ID = process.env.CLIENT_ID;
const JWKS = createRemoteJWKSet(
  new URL(`https://login.microsoftonline.com/${TENANT}/discovery/v2.0/keys`),
);
const ENTITLED_ROLES = new Set(["cowork-user", "cowork-power-user"]);

// inside handleBootstrap(req, res)
const token = (req.headers.authorization ?? "").replace(/^Bearer /, "");
let payload;
try {
  ({ payload } = await jwtVerify(token, JWKS, {
    issuer: `https://login.microsoftonline.com/${TENANT}/v2.0`,
    audience: CLIENT_ID,
    algorithms: ["RS256"],
  }));
} catch {
  return res.status(401).json({ error: "invalid_token" });
}
const roles = payload.roles ?? [];
if (!roles.some((r) => ENTITLED_ROLES.has(r))) {
  return res.status(403).json({ error: "not_entitled" });
}
```